**A morning at Code with Claude: where Jason Tangen's talk sat in the schedule**

**08:30 – 09:30.** The Code with Claude agenda began with check-in and breakfast.

**09:30 – 09:45.** Boris Cherny of Anthropic was listed for the Community general session on the Founder stage.

**10:00 – 10:30, Builder stage.** This slot held "What happens when domain experts can finally build", a talk by the University of Queensland's Jason Tangen. The topic was the meeting of deep domain knowledge and AI-native tooling. Its description told of a professor of cognitive science who had researched expertise, decision-making and learning for 20 years and who, using Claude Code, shipped three production tools within six months. The talk was billed as making a case about the future as well: that people who have spent decades understanding a problem will be the source of the next wave of AI products.

**10:00 – 10:30, Founder stage.** At the same time, the agenda listed "Building AI-native across industries with NTT, Mizuho and Mercari", with Carlos Donderis of Mercari, Takashi Ebihara of NTT Inc and Tatsuto Fujii of Mizuho Financial Group, Inc.

**10:00 – 10:45, Workshop.** A third option also started at 10:00. Jason Schwartz of Anthropic was scheduled to lead "How we Claude Code", which ran 15 minutes longer than Tangen's slot.

An attendee choosing at 10:00 thus had three sessions to pick from. The Founder stage offered speakers from three companies, the workshop had an Anthropic presenter, and the Builder stage had Tangen, a university speaker, whose session description centred on one professor's three production tools and on the claim about long-time domain experts and future AI products.